**Q: Before we run a Claude Code modernization workflow, is it true we need a dedicated machine plus commitments from other teams?**

Both appear among the prerequisites in Anthropic's guide "How to prepare for AI-driven code modernization projects" (September 23, 2026). The environment needs a dedicated remote host for running the workflow, with the codebase and other relevant sources reachable by Claude. It also needs the test capacity required by the certificate (the conditions every change must meet), along with anything that strengthens the certificate: production telemetry, a prod-parallel setup, or production data for replay. On the team side, get agreement from other teams that depend on the codebase on how they take part, such as signing off on the certificate or reviewing changes, with reviewer time set aside.